With `egress.mode` at `closed` or `gateway`, Kubernetes sandboxes in self-hosted Claude Managed Agents are subject to startup checks after an upgrade from 0.16.0 or earlier. A sandbox doesn't start if it can reach the internet over IPv6. It also doesn't start if it can reach node-level DNS, for example NodeLocal DNSCache. Run the startup checks yourself and close any route that they show to be open.